Lena's travel app streams Claude's replies through the Claude API so they appear as they are written. Whenever Claude decides to call her flight lookup function, her parser crashes, because each piece she receives is an unfinished fragment of JSON.

This is how streamed tool use works, according to the evaluation set in the Claude Cookbook guide "Retrieval augmented generation" (July 2, 2024). A `tool_use` content block, the part of a response that carries a tool call, arrives as partial JSON strings in `content_block_delta` events. The pieces are meant to be collected before parsing.

Lena's client should append each delta to a buffer and wait for the `content_block_stop` event. Once that event has arrived, she parses the accumulated string as JSON. Pydantic is one parsing option, and the helpers in the SDK are another.